**`/btw` history keys**

`/btw`, the Claude Code command for side questions, got new history-browsing keys in version 2.1.257. Browsing moved from `←`/`→` to `Shift+←`/`Shift+→`, and `[`/`]` work as an alternative. These keys step through the user's recent side questions and then back to the live answer.